**Our members tag individual chats, not just projects. How do I get those tags into a cost report URL?**

Write `claude_apps` where you would otherwise write `claude_project`. The usage and cost endpoints of Claude Platform's Usage and Cost Analytics API (tag reporting is in beta, header `analytics-usage-cost-2026-08-24`) then include chat and session tags when you group or filter by a tag. With the key `cost_code` and the value `CC-4410`:

```
group_by[]=tags.claude_apps[cost_code]
tags[claude_apps][cost_code][]=CC-4410
```

The first line groups by the tag, and the second filters on one value. Note the punctuation: a group-by value starts with `tags.`, and a filter starts with `tags[`. Substitute your own key and value, and use `-g` with cURL so that the brackets are sent as written.